Puzzle hints from an escape-room design tool are usually careful and detailed. Whenever a refused prompt gets answered by the backup model, the hints seem to disregard the effort and thinking options that the developer chose, and no error appears.

The tool runs `claude-opus-5` with server-side fallback, a Claude API beta (header `server-side-fallback-2026-07-01`) in which the API retries a refused request on a model from `fallbacks`. When the fallback answer ignores an effort or thinking setting, the fix is to set that field on the `fallbacks` entry itself. An entry accepts `model`, `max_tokens`, `output_config`, `speed` and `thinking`.

The silence has an explanation. A value that the fallback model doesn't support falls to that model's default, and the API raises no error. The developer should pick values for the entry that the fallback model supports.